**`api_key_id`, `session_id` and `service_account_id` filters**

List Memory Versions, a beta Claude API endpoint that lists a memory store's version history, has three optional query parameters that select versions by author. `api_key_id` keeps only versions written with the API key that has that ID. `session_id` keeps only versions written by that session. `service_account_id` keeps only versions written by the service account with that `svac_...` ID.

```bash
curl "https://api.anthropic.com/v1/memory_stores/$MEMORY_STORE_ID/memory_versions?session_id=sesn_011CZkZAtmR3yMPDzynEDxu7" \
    -H 'anthropic-version: 2026-10-21' \
    -H 'anthropic-beta: agent-memory-2026-07-22' \
    -H "Authorization: Bearer $ANTHROPIC_API_KEY"
```